A paralegal is asked during setup who handles escalations at her company. The answer already sits in a document her team wrote, and she has no wish to reconstruct it from memory. In the employment-legal plugin from the anthropics/claude-for-legal repository, the `cold-start-interview` skill tells Claude to assume that such answers exist somewhere in writing.

That assumption covers a company description, playbook, escalation matrix, style guide, handbook, jurisdiction list or matter portfolio. Claude is to prompt for a link or a paste before asking the user to type anything from memory. For anything longer than a sentence, the default ask is: "Paste a link or a doc, or give me the short version." The skill's reason is that an interviewer who makes people re-type what they have already written has failed the first job of an interviewer. She can paste the existing document.